On Claude Managed Agents, the schedule is part of each agent's deployment. For Shahboz Ibragimov, a business development representative on Anthropic's Japan team, this means that his agents run whether or not his laptop is open, and even when it is offline. He wrote in October 2026 that he sets the cadence and timezone in the Console, next to the deployed agent's instructions and tools, and that he has no cron jobs to maintain.